Nadia runs a community theater and is happy for Claude to move quickly on most things. One action in her connected Slack workspace is different: she wants to be asked every single time. So far she has typed "check with me first" at the top of each request.

Claude has a setting for this at the level of the individual connector tool, meaning one action that a connected app makes available. Nadia opens the connector's **Permissions** tab and sets that tool to **Always ask**. With that enabled, Claude is built to ask before each use of the tool.

Some limits apply. The option isn't offered on every account, and there are exceptions to the behavior. On Team and Enterprise plans, the organization's settings come first. Connectors are managed from **Customize** in the sidebar, or **Plugins** or **Explore** where those appear instead.